Connecting the Claude and MongoDB RAG notebook (Claude Cookbook, March 2024, Python) to MongoDB Atlas takes one piece of information from the cluster: its URI. After copying that URI from Atlas, you can keep it in a `.env` file or something equivalent, or add it to the Secrets environment in Google Colab. In Colab Secrets, the variable is named `MONGO_URI`, which matches the name the notebook looks up:

```python
from google.colab import userdata

mongo_uri = userdata.get("MONGO_URI")
```